An airport parking helpline gets an error back from requests for its quick-reply assistant. Credentials are fine and the prompt is unchanged. The configuration names Opus 4.8 and sets `speed: "fast"`, so the on-call developer considers falling back to Opus 4.7 with the same setting.

That fallback would fail in the same way. Fast mode has been removed from both Opus 4.7 and Opus 4.8, and `speed: "fast"` on either model returns an error.

There are two ways forward in Claude Managed Agents (beta). The developer can drop the `speed: "fast"` setting, or move to a model that still offers fast mode. Claude Opus 5.5 offers it on the Claude API and on Claude Models on Google Cloud (Anthropic managed), while Claude Opus 5 offers it on the Claude API only.

```python
# Python, model value for the agent
model={"id": "claude-opus-5-5", "speed": "fast"}
```